**My handler for Claude's bash tool crashes when `command` is missing. Isn't it always there?**

It isn't. With the Claude API bash tool (`bash_20250124`), `tool_use.input` has one of two shapes: `{"command": "<string>"}` or `{"restart": true}`. A restart request carries no command.

Test for `restart` first. When it is set, reset your shell session and return a confirmation string. In the other case, run `command` and return stdout and stderr combined. In this Python sketch, `reset_session` and `run_isolated` are functions that you write:

```python
def handle_bash(tool_input):
    if tool_input.get("restart"):
        reset_session()
        return "Shell session restarted."
    stdout, stderr = run_isolated(tool_input["command"])
    return stdout + stderr
```

The returned string goes back to Claude in the `tool_result`.